**If I append a system-role message in the middle of `messages[]`, is it just treated as more user text? And what if my model doesn't accept one?**

On Claude API models that support mid-conversation system messages, a `{"role": "system", ...}` entry in `messages[]` is treated as an operator-authority instruction, not as user text. That makes it a way to update an agent's instructions without editing the system prompt, which would invalidate the prompt cache. Some models don't support these messages. For those, fall back to placing the instruction in a `<system-reminder>` text block within the user turn:

```json
{"role": "user", "content": [{"type": "text", "text": "<system-reminder>Keep status updates to one sentence.</system-reminder>"}]}
```